**One memory has a wrong sentence in it. Should I rerun the dream with a correction in `instructions`?**

A rerun is unlikely to help. The dreaming pipeline in Claude Managed Agents is a synthesis pass over its inputs, the memory store and the session transcripts. It is not an editor applied to the store's text. Imperative directives that target particular lines, like "change sentence X to Y" or "fix the count in section Z," generally produce no change.

For a fix this narrow, use the Memory Stores API directly on the output store, the new memory store that the dream produced, and edit that individual memory there. Save `instructions` for broad guidance such as focus areas or output conventions. Dreams are in research preview on the Claude API.